**Don't you still have to grow the team before a startup can make money? I always took headcount as the sign that things were working.**

Anthropic's "The founder's playbook: Building an AI-native startup" treats that view as part of the traditional model. That model assumed hiring engineers to build, salespeople to sell and ops people to run the business, and it read headcount as a sign of organizational momentum and product maturity. The playbook describes early-stage startups in 2026 as radically different: extremely lean by design, often just the founder alone or with a few others. By centering both technical and organizational development on AI as infrastructure, it says, they can reach product validation, early revenue or even profitability before scaling the team.